**Do custom Claude iOS widgets eat into my usage? Mine says "Daily limit reached."**

They do. Making or changing a widget counts toward your plan's usage limits, and so does each answer a widget gets from Claude. Claude can also check a widget's actions for safety, and those checks count too. The message you see comes from a per-widget cap: each widget can ask Claude 30 times a day on each device, and after that it can say "Daily limit reached." Custom Home Screen widgets in Claude for iOS are in beta on the Pro, Max, and Ultra plans.